**No write-access repositories listed after a wildcard entry was removed**

An admin removes an `owner/*` entry from a Claude Tag Bundle, and the Activity Feed's `ccr_agent_proxy_profile_updated` event has a `github_access_changes` item that names no repository as having lost write access. This is expected, and adding such an entry behaves the same way. Code that inspects only the added and removed lists therefore overlooks the change. Compare `previous_access_mode` with `access_mode` instead, reading the value `all` as `owner/*`. The feed records changes while the Compliance API is on; the Claude Tag API itself is a Claude Enterprise-only beta.